`2.+` in Gradle and `[2.0.0,3.0.0)` in Maven keep the Anthropic Java SDK at major version 2 for Claude on Amazon Bedrock's `bedrock-runtime` endpoint. That is the last major version before API version `2026-10-21`, which Claude models numbered 4.6 or lower don't support on Bedrock. Both required artifacts carry the constraint.

```groovy
implementation("com.anthropic:anthropic-java:2.+")
implementation("com.anthropic:anthropic-java-bedrock:2.+")
```

```xml
<dependency>
    <groupId>com.anthropic</groupId>
    <artifactId>anthropic-java</artifactId>
    <version>[2.0.0,3.0.0)</version>
</dependency>
<dependency>
    <groupId>com.anthropic</groupId>
    <artifactId>anthropic-java-bedrock</artifactId>
    <version>[2.0.0,3.0.0)</version>
</dependency>
```